An insurance-quoting firm writes its internal tooling with a plain HTTP client. A colleague's Python script, which uses Anthropic's SDK, lists the company's alert URLs, and a developer is porting it to raw requests. She copied the path and the credentials, and wonders whether the SDK adds anything she can't see in the script.

It does. Organization webhooks, which send events about your organization to URLs you register, are in beta on the Claude API. Every request under `/v1/organizations/webhooks` must include this header:

```
anthropic-beta: webhooks-2026-10-07
```

The SDK and the CLI attach it automatically, which is why the Python script never mentions it. Her hand-built client has to set it on list, create, get, update, delete, and secret-replacement requests alike. Setting it once in a shared wrapper for these paths covers all six.